**Workflow run threads on the Managed Agents primary stream**

A workflow run's threads, created when the Claude Managed Agents (beta) server runs a program written by the primary agent, report their lifecycle on the primary stream at `/v1/sessions/{session_id}/events/stream`. Each sends `session.thread_created` carrying the run's `workflow_run_id`, plus `session.thread_status_running`, `session.thread_status_idle` and `session.thread_status_terminated`. The same stream receives `workflow_run.*` events and cross-posted tool calls that need your client. A run thread's prompt, an `agent.thread_message_received` event, stays on that thread's own stream.